**New to this. I leave comments in Todoist a lot and I use sections. Does the Todoist plugin for Claude have anything for those?**

Both are covered in the tool list on the Todoist plugin's Claude marketplace page. For comments there are three tools: `add-comments`, `find-comments` and `update-comments`. Sections have two: `add-sections` and `find-sections`. Comments and sections thus each have an add tool and a find tool, and comments have an update tool as well. Among the 24 tools that the Todoist listing names, none is an update tool named for sections.